Read-only tools such as `glob` and `grep` can be marked parallel-safe when they are exposed as dedicated tools in a Claude API agent. Parallel-safe means that the harness, the developer's code that handles Claude's tool calls, may run them at the same time rather than one after another. The same searches issued through bash lose this option, because the harness cannot identify them as safe.